Bringing a design into Canva from a URL, and then checking how that import stands, are handled by two separate tools when working from Claude. The import itself is done with import-design-from-url, while the status check is done with get-design-import-from-url-status. Both are included in the Canva connector listed in the Claude marketplace.